**Does removing a repository cut off a Claude Tag session that is in progress?**

Not at once, and not for content that the session already has. A change to a Bundle's write access or read-only list does get to running sessions, but with a delay. Anything that a session copied from the repository before the removal stays with that session. Plan for both effects when you revoke a repository through the beta Claude Tag API (Claude Enterprise organizations only) with Update Bundle Repositories.